Anthropic's frontend-design skill, in claude-plugins-official, tells Claude that an action keeps the same name through the whole flow of an interface. A button that says "Publish" should produce a toast, the brief confirmation message, that says "Published." The skill's reasoning is that an interface's vocabulary is the signposting for someone navigating the product, and that cohesion and consistency are how people learn their way around.